**Authenticating with a JWT in the Zoom Meeting SDK for Windows**

Authentication with a JWT on Windows is done by passing an `AuthContext&` to `SDKAuth`, which returns `SDKError`. The auth callback, an `IAuthServiceEvent*`, is registered through `SetEvent`, and a logout is made through `LogOut()`; these also return `SDKError`. To read the auth status, an app calls `GetAuthResult()` and receives an `AuthResult`. Account info comes from `GetAccountInfo()` in the form of an `IAccountInfo*`. In the Zoom Meeting SDK, as described by the Zoom plugin in Anthropic's knowledge-work-plugins repository, the interface holding these methods is `IAuthService`.